# Troubleshooting the Claude for Small Business plugin

Each entry covers a symptom you may see when running the skills of the Claude for Small Business plugin in Claude.

**The Monday brief has only one section.** The `/monday-brief` skill writes a section per connected tool, so one connection yields one section. Connect another tool and it fills in another section.

**A number in the brief looks wrong.** The skill notes which tools it read from. Open the tool in question and verify the figure there.

**Some records never appear.** Your existing permissions hold in every connected tool. Claude reads what your account can read and cannot see data that you lack access to, so check whether your account can open those records.

**No brief arrived on Monday.** The one-page brief, with its short ranked list of what to act on first and the reason for each item, is ready every Monday morning if you put it on a schedule. Confirm that you did.

**A correction didn't carry over to the next run.** Telling `/monday-brief` what to lead with, or telling `/invoice-chase` that you chase at 15 days, is the first step. Ask Claude to add the change to the plugin, then save the plugin again when Claude shows the updated version. The next run uses the change.

**Claude acted without asking.** The skills tell Claude to get approval before it sends, posts or pays, but your permission settings and what you allow each tool to do also determine when it must stop. Some settings let it proceed, and one of them may be your default. Where money or customers are involved, check both, set Claude to ask first, and read each action before approving.